**Where does Terraform show why a deployment got paused?**

Look at `paused_reason` on the `anthropic_beta_deployment` resource in the Anthropic Terraform provider. It is read-only, so you inspect it rather than configure it, and it has two nested attributes that are also read-only: `error` and `manual`.

The `error` branch nests one level further. `paused_reason.error` contains its own `error` attribute, so the full path is `paused_reason.error.error`, and that attribute holds the failed run's error. Beneath it are the specific error types, such as `agent_archived_error` and `file_not_found_error`.